A design engineer at a small bracket shop has three candidate designs in a spreadsheet, with criteria, weights and figures pasted from a simulation report. Her team has no live link to its business systems and no CAD software hooked up to Claude, and she assumes a formal comparison is out of reach.

It isn't. The trade-study-report skill in Anthropic's Claude for Manufacturing plugin runs entirely from a filled-in trade study matrix and pasted figures, with no connector and no CAD backend at all. The matrix holds the criteria, weights, options and scores. Because the skill does not run analysis itself and only reads scores that already exist, those inputs are enough. She can say "compare these options" and get a scored comparison, a sensitivity analysis and a draft decision memo to review and sign.